Before committing an edit to a shell script in the claude-for-msft-365-install plugin, a junior developer wants to know which quick checks to run and where to run them from.

The plugin's `verify` skill, in the anthropics/financial-services repository, defines a lint gate of two commands:

```bash
python3 scripts/check.py           # from the REPO ROOT, not the plugin dir
bash -n claude-for-msft-365-install/scripts/<script>.sh
```

He runs the first from the repository root, not from inside the plugin directory, and puts the name of the script he edited in place of `<script>` in the second.

`check.py` does two jobs. It lints every manifest, and it self-installs the pre-commit hook that patch-bumps `.claude-plugin/plugin.json`. The skill says to run `check.py` before committing.